The Synapse.org integration for Claude is built by Sage Bionetworks and connects Claude to the Synapse platform for biomedical data. Researchers use it in three ways. They can discover biomedical data across all of Synapse, they can look at how projects are structured, and, if they are authorized users, they can retrieve information on their own data assets. The integration is intended to support research and analysis workflows carried out in Claude.